**I gave Claude Tag a task an hour ago, then started a new Slack thread to ask how it was going. It had no idea what I meant. What happened?**

Your new thread started a second session, and that session knows nothing about the first one. The session that is running your task belongs to the original thread.

Go back to the thread where Claude Tag is doing the work and ask there, for example:

```text
Status check — what's done and what's left?
```

A reply in that thread goes to the session running the task, with its full context. Since Claude is already working in that thread, you can leave off the @-mention.